**Where `cma-server-admin` is and what it manages**

`cma-server-admin` ships at the top of the self-hosted Claude Managed Agents release archive and is run from there as `./cma-server-admin`. For environment keys, this admin CLI has three subcommands: `mint-key` creates a key, `list-keys` gives you key IDs, and `revoke-key` revokes one. It fills a gap left by the Helm charts, which renew only the key that they created. Any key you made yourself for your own workers is replaced with this tool.